A sales enablement specialist wants her team's AI assistant to find past calls by meaning rather than by exact title and to bring back summaries and transcripts. Her developer asks what must be set up first. Pattern B, "MCP-first AI tool workflows," gives the order. It is one of three chaining patterns in the "APIs vs MCP Routing" guide of the partner-built Zoom plugin in Anthropic's knowledge-work-plugins repository, and it uses two skills:

1. `zoom-oauth` covers the user OAuth token.
2. `zoom-mcp` covers semantic meeting search, summaries, recordings/transcripts, and tool invocation.

Authentication comes first because the MCP server requires that user OAuth token. MCP is the route through which an AI agent chooses Zoom tools according to context, and the guide calls Zoom MCP best for AI-driven tool-based workflows, which describes what her team is asking for.